The `/demand-received` skill in the claude-for-legal litigation-legal plugin limits what Claude does with the law cited in a demand letter. During the merit assessment, Claude considers whether the cited provisions and statutes are actually applicable, but the skill adds this instruction: "Flag cites for user verification — do not attempt to validate law autonomously." Checking those citations is left to the user.